The code-owners skill is included in the Glean plugin for Claude, and it identifies who owns, maintains or has expertise in a specific code area. It is meant for three kinds of question: who to talk to about a system, who to request a code review from, and who has been actively working in a codebase.